**I'm new to this. I ran the single-loop version of the Tamberwick Home support desk from single-agent-loop-kit, and it failed a task the baseline passed. What should I do before deciding the single loop is worse?**

Read that task's trace first. The runbook for the support-desk example in Anthropic's single-agent-loop-kit repository says that if the single loop loses a task, you should open its trace in `.claude/hillclimb/support-desk/single/traces/` before you draw a conclusion. Here `single` is the variant name given to the run of the `single_loop/` app, and `baseline` is the original router with six subagents. The runbook is also plain that the output stands as it is: "Whatever the comparison prints is the result." So the lost task stays in the numbers, and the trace is what you study before interpreting it.